A database migration assistant on `claude-sonnet-5-5` should show the user each SQL statement partway through a turn, before it moves on to the next step. The developer prompted Claude to write the SQL in its notes between tool calls, but users see a short description in place of the statement.

Those notes can be progress updates (beta). On Claude Sonnet 5.5, notes longer than a sentence or two arrive as `thinking` blocks, and the text returned for an update is a summary of the note. A summary isn't a way to deliver exact wording.

When Claude has to show exact text during a turn, such as code, give it a tool that sends the user a message. The developer defines that tool, Claude calls it with the SQL as input, and the application displays what the `tool_use` block contains.